A team that already keeps repository instructions for Claude Code can have Claude Tag pick them up too, because both products use the same format for these files. Loading happens at the moment Claude clones the repository, and it applies to a repository Claude has been granted. Two kinds of file come in that way:

```text
CLAUDE.md
.claude/rules/*.md
```

An `.mcp.json` in the same repository is an exception and stays unloaded.